Sailors using a marina's app get a two-sentence digest of each coastal forecast, written by Claude Haiku 5.5. Wanting to grant the model a small, capped allowance for reasoning, the developer adds this to the TypeScript request and receives a 400:

```typescript
thinking: { type: "enabled", budget_tokens: 1024 },
```

The number is not the problem. Claude Haiku 5.5 supports only adaptive thinking in the Claude API, the form of extended thinking that takes no fixed token budget, and sending `budget_tokens` to it returns a 400 error. Adaptive thinking is also on by default for Claude Haiku 5.5, so there is nothing to enable. Deleting the line fixes the call:

```typescript
const response = await client.messages.create({
  model: MODEL_ID, // Claude Haiku 5.5
  max_tokens: 16000,
  messages: [{ role: "user", content: "Summarize this forecast: ..." }],
});
```